A user of the claude-for-legal litigation-legal plugin who says "we got a demand letter", asks Claude to "triage this demand", or simply shares an incoming demand for evaluation is describing the situations one particular skill is meant for. That skill takes the path of the incoming document and accepts a custom slug for it, as its argument hint `[path-to-incoming] [--slug=custom-slug]` indicates. It is the demand-received skill from Anthropic's repository, invoked as `/demand-received`.